The Whimsical plugin's listing in the Claude marketplace names three use cases. The first is brainstorming with sticky notes, and the second is mapping team processes. The third is turning a technical discussion into an implementation plan, with diagrams embedded directly in the document. In the listing's own words, users can "Brainstorm with sticky notes, map team processes, or turn a technical discussion into an implementation plan".